The narrative-arc reference of the QuickDesign skill, kept in the anthropics/claude-plugins-community GitHub repository, covers AI videos generated as several segments. It requires a 3-beat storyline (open → reveal → close) to be planned before any prompt is written. One arc is chosen, and each segment's action line, the sentence that prescribes what the subject does, must advance its beat. The reference warns against three independent micro-action prompts: these give Seedance, the video model (the QuickDesign CLI offers Seedance 2.0), no through-line, and the result is random gestures.